Amara maintains the monitoring for a team's nightly code-review agent. She wants one audit row each time the agent's standing against its usage limits shifts, showing which session was affected and what the new state is.

In the Python Agent SDK, that shift arrives as a `RateLimitEvent`, a message emitted when rate limit status changes. The dataclass has three fields, and they map directly onto her columns:

```python
@dataclass
class RateLimitEvent:
    rate_limit_info: RateLimitInfo
    uuid: str
    session_id: str
```

`rate_limit_info` is a `RateLimitInfo` object with the current rate limit state. `uuid` is the unique identifier of the event, and `session_id` identifies the session. The status itself is one level down, so Amara writes `event.rate_limit_info.status` to her row, next to `event.uuid` and `event.session_id`.